Whether a Claude model in Microsoft Foundry runs inference on Azure or on Anthropic infrastructure is something you decide yourself. The decision comes up while you are creating the Claude deployments that Claude Code will call, in the Microsoft Foundry portal. The setting that controls it, selected when you configure a deployment, is that deployment's hosting option.